Once an Agent Skill has produced output on the Claude API, a C# program reads it as a stream, starting from the output's file id. The id is passed to the download method of the Files client in the Anthropic C# SDK, `client.Files.Download(fileId)`. The stream then comes from the response of that download, through its `ReadAsStream()` method. Agent Skills work on the non-beta endpoint.

```csharp
// client.Files.Download(fileId)  ->  response  ->  response.ReadAsStream()
```